**How does the new Compose stack find my existing data?**

*Question:* If 0.20.0 of self-hosted Claude Managed Agents runs from a new directory, how do I point it at my current database and volumes?

**Answer:** The new archive includes `keep-names.sh`, which records your database and volume names in `.env` so that the new stack finds your data. Keep the old stack running, go to its Compose directory (the one holding its `docker-compose.yml`), and run:

```bash
releases="<directory>"
tar -xzf "$releases/<archive>.tar.gz" -C "$releases" &&
sh "$releases/<archive>/compose/keep-names.sh" && cp .env compose.config.yaml "$releases/<archive>/compose/"
```

Replace `<directory>` with the full path of the permanent directory that holds the new archive, and `<archive>` with its file name minus `.tar.gz`. The last step copies your settings into the new Compose directory. Should a command fail, resolve the error before editing the new files.